A long-term substitute has been handed a sixth-grade science class and a topic, but no puzzling event to build the lesson around. She wants help choosing one, and she wants to be able to tell her own choices apart from the assistant's.

The science reference of `k12-lesson-plan-creation`, a skill in Anthropic's anthropics/k12-teacher-skills repository, handles both needs. It tells Claude to note whether the teacher has specified a state or NGSS Performance Expectation code, such as `MS-LS2-3`, or a topic. Claude also notes whether she has given an anchoring phenomenon or unit context. Where she has not, Claude draws on its calls to the Learning Commons Knowledge Graph, which are described in `learning-commons-kg.md`. Any selections made this way are flagged as suggested in Section 1 of the plan.